Rate limits were shared between coding sessions run in the cloud and every other kind of Claude Code usage, Anthropic stated on October 20, 2025. Under that arrangement, a task delegated from the browser counted against the same limits as the rest of a user's Claude Code work. The statement came in the announcement of Claude Code on the web, now known as cloud sessions.